**Testing the plumbing before believing a score**

*First time evaluating an agent built on the Claude API. It's supposed to save notes and use them later. How can I tell that part is really hooked up when the eval runs?*

Run a one-off probe before you trust any score. For a memory store, write a value and read it back through the same path that the eval uses, which shows the mechanism takes effect end-to-end. For a tool that the agent should call, confirm that it actually appears in the agent's tool list. Anything else the score depends on, such as a file the agent should read, needs its own end-to-end probe. The `/claude-api hillclimb` workflow treats this as a must-pass check before round 1 of tuning against a fixed eval.